**Q: F1 is just the average of precision and recall, right?**

Not the ordinary average. In the Claude Cookbook's retrieval augmented generation (RAG) guide, the F1 score is the harmonic mean of the two, calculated as 2 × (Precision × Recall) / (Precision + Recall). Precision is the share of retrieved chunks that are correct, and recall is the share of correct chunks that were retrieved.

A harmonic mean tends toward the lower value. With precision at 0.2 and recall at 1.0, the simple average would be 0.6, but F1 comes out at about 0.33. The score runs from 0, the worst performance, to 1, which means perfect precision and perfect recall. Higher F1 generally signals better overall performance.